A game studio's tools programmer sees that a long agent run is polishing the wrong menu. He wants to redirect it without shutting it down. The Claude Code config in Anthropic's repository anthropics/cwc-long-running-agents has a steer hook for this, `.claude/hooks/steer.sh`, which surfaces the content of `./STEER.md` to the agent once and then clears it. He writes his correction into `STEER.md` in the project. The config's CLAUDE.md tells Claude how to read such input: messages prefixed `OPERATOR STEERING:` come from a human through the steer hook, and Claude is to treat them as higher priority than its current plan. His note about the menu therefore outranks whatever Claude had lined up next. The hooks need `bash`, `git` and `python3`, and without `python3` they silently do nothing.